An item that a promotion would push below its price floor has to be flagged to the operator in the merchant agent's reply. Dates need care too: a weekday name must be derived from the dates that were returned, and if Claude is uncertain, it states only the dates. Both instructions apply to promotions and date-bound moves, and both appear in the pricing-promotions skill of Anthropic's commerce-agents repository.